Fatima added a folder of shared team tooling to her Claude Code session. Most of its skills run under their usual names, but one command, whose name resembles that of a prompt from an MCP server, now appears with the folder's name in front.

That prefix came with Claude Code 2.1.361 (January 6, 2027). The release changed skills and commands from added folders whose names look like an MCP prompt's to run as `<folder>:<name>`.

To run it, Fatima uses the name of the added folder, then a colon, then the skill or command name. The change was reported for skills and commands that meet both conditions: they come from an added folder, and their names look like an MCP prompt's.